# Code review: string matching in a Rust error handler

The pull request below handles failures from a Claude API Messages call made with the Rust SDK (the `anthropic` crate, in beta). It includes this match arm:

```rust
Err(CallError::Api(error)) if error.to_string().contains("rate limit") => {
    eprintln!("Rate limited: {error}");
}
```

**Comment 1: don't test the message text.** The Rust SDK gives failures a structure. `CallError` is an enum whose variant says what sort of failure happened, and an API error has a `kind()` method that returns an `ApiErrorKind`. Match on those two and never on the text.

**Comment 2: timeouts have their own variant.** `CallError::Timeout` catches them, separately from `CallError::Api`.

**Comment 3: one precise failure needs its code.** The description says the service should report an enforced spend limit differently. For a specific failure like this, compare `error_code()` against an `ErrorCode` value. Rust runs the first arm that matches, so the narrower check goes first.

Suggested replacement:

```rust
use anthropic::{ApiErrorKind, CallError};

match client.messages().create(params).await {
    Ok(message) => println!("{}", message.text()),
    Err(CallError::Api(error))
        if error.error_code() == Some(&anthropic::error::ErrorCode::EnforcedSpendLimitReached) =>
    {
        eprintln!("Spend limit reached: {error}");
    }
    Err(CallError::Api(error)) if error.kind() == ApiErrorKind::RateLimit => {
        eprintln!("Rate limited: {error}");
    }
    Err(CallError::Timeout(error)) => eprintln!("Timed out: {error}"),
    Err(error) => return Err(error.into()),
}
```

**Comment 4: about the planned retry wrapper.** The description mentions adding one in a follow-up. Before doing so, note that retrying failed requests is something the SDK does on its own.